**KYC Screener plugin: which skill runs first, and what does it extract?**

Start with kyc-doc-parse. In the KYC Screener plugin on the Claude marketplace, that skill is described as the first step of KYC (know your customer) screening. It takes an investor or client onboarding packet and parses it into structured fields in five areas: identity, ownership, control, source of funds, and document inventory. Rules are applied afterward by a separate skill in the same plugin, kyc-rules, which works on a parsed onboarding record and is meant to be used after kyc-doc-parse.